**Q: My Documents folder is redirected to the company file server and Windows keeps it available offline. Surely it's safe to attach for a task, because Claude can't delete anything unless I approve it?**

Don't attach it. For tasks in Claude Desktop on third-party (3P) on Windows, avoid any network folder that Windows keeps available offline through its Offline Files feature, and a redirected Documents folder is one example. In such a folder, a shell command that the agent runs to rename or save a file can delete the file instead, removing it from both your computer and the file server.

Approval doesn't protect you here: the deletion can occur even if you never approved deleting files. Work in a folder on the `C:` drive and copy the results over yourself.